**Q: MakeBox Telegram Bot MCP has a "Verified" label in the Claude marketplace. That means Anthropic built it, right?**

No, Anthropic did not make it. The MakeBox Telegram Bot MCP plugin, which connects Telegram bots to Claude for drafting and publishing, is made by MakeBox AI. "Verified" is the plugin's developer tier, and it refers to the developer: Verified plugins come from developers whose identity Anthropic has verified. In this case, the label tells you that Anthropic has confirmed the identity of MakeBox AI, the developer named on the listing.